An unconditional grant of `sts:GetWebIdentityToken` is not the only option for callers of Claude Platform on AWS. A custom IAM policy can copy what `AnthropicFullAccess`, `AnthropicLimitedAccess` and `AnthropicReadOnlyAccess` do: allow the action only when the gateway is the caller and the audience is `https://api.anthropic.com` or `https://platform.claude.com`. The keys that express this are `aws:CalledViaLast` and `sts:IdentityTokenAudience`.

```json
"Condition": {
  "StringEquals": {
    "aws:CalledViaLast": "aws-external-anthropic.amazonaws.com"
  },
  "ForAnyValue:StringEquals": {
    "sts:IdentityTokenAudience": [
      "https://api.anthropic.com",
      "https://platform.claude.com"
    ]
  }
}
```